Lucía, a product analyst, prefers windows to terminals and uses Claude Code in the Desktop app. A colleague's instructions for a many-agent research job describe a text menu of choices in the CLI, and she can't find that menu or tell where the job's status will show up.

The job is a dynamic workflow, a JavaScript script that Claude Code runs in the background to orchestrate many subagents. It is available on all paid plans, with Anthropic API access, and on Amazon Bedrock, Google Cloud's Agent Platform and Microsoft Foundry. On Pro, she first turns it on from the Dynamic workflows row in `/config`.

In the Desktop app, the approval arrives as a card showing the workflow's name, and she approves the run from that card. The progress view then appears in the Background tasks side pane.